**Which Claude Admin API endpoint shows the allowed values for one project tag key?**

*Our Claude Enterprise org has a project tag key, and I want to pull the values on its list programmatically. What do I call?*

Send a `GET` request to `/v1/organizations/apps/project_tag_keys/{project_tag_key_id}/values`. This is List Project Tag Values, part of the Admin API for project tags, which is in beta for eligible Claude Enterprise organizations. Replace `{project_tag_key_id}` with the ID of the tag key. The response contains the values on that key's list, sorted by the lower-case form of each value, so capitalization doesn't affect the order: a value such as `alpha` comes before `Beta`. The call needs an organization-level Admin API key with the `read:project_tags` scope and the header `anthropic-beta: ce-project-tags-2026-10-09`.